Claude Opus 5.6, the current Opus model, differs from legacy Claude Opus 5 in four listed ways. It costs $4 / $20 per million input/output tokens instead of $5 / $25. Its knowledge cutoff is Oct 2026 instead of May 2026. Its default effort on the Claude API is `medium` instead of `high`. Its adaptive thinking, where the model decides how much to think, is always on. Both models have a 1M-token context window and 128K max output.